An office coordinator at a community theater has four jobs on her desk this month: polling the audience about next season, gathering comments after a show, taking in requests from people who want to join the crew, and signing up children for a workshop. She wonders whether a single form tool for Claude fits all of them.

The listing for the Tally plugin in the Claude marketplace names four uses that it calls the plugin perfect for: surveys, feedback forms, applications and registrations. Her tasks line up one to one. The audience poll is a survey, the post-show comments call for a feedback form, the crew requests are applications, and the workshop sign-up is a registration.

For each, the listing's method is the same: she describes what she needs in plain English, and the app generates the questions.